Mei maintains a shared HTTP client for her university's IT department. A colleague asked her to add a call that lists their Claude Tag Bundles, and she needed to know what to put in the request besides the URL and the key.

List Bundles, the beta Claude API endpoint `GET /v1/organizations/claude_tag/bundles`, accepts two optional headers. One is `anthropic-version`, a string. The other is `anthropic-beta`, an array of AnthropicBeta values. Anthropic's example request sends both, with these values:

```
anthropic-version: 2026-10-21
anthropic-beta: experimental-claude-tag-2026-10-21
```

Mei chose to match the example exactly. She added a per-call header setting to her client so that the List Bundles request carries `2026-10-21` as the version and `experimental-claude-tag-2026-10-21` as the beta value, without changing what the department's other calls send.